Building an unfamiliar Claude API command in the shell goes in two lookups. First find the resource, then find the flags of the action you want. The Anthropic CLI answers both with `--help`:

```sh
ant --help                   # resources
ant messages create --help   # flags of this subcommand
```

The pieces then fit the CLI's command grammar, in which the subresource is optional: `ant <resource>[:<subresource>] <action> [flags]`.